**Grafana's alerting path prefixes**

Three prefixes divide the alerting endpoints of the Grafana HTTP API, as listed by the grafana-api skill reference in Anthropic's claude-tag-plugins repository:

```
/api/v1/provisioning/
/api/alertmanager/{am_name}/api/v2/
/api/prometheus/{am_name}/api/v1/
```

The first holds the unified-alerting provisioning endpoints, the second the Alertmanager-compatible endpoints, and the third the Prometheus-compatible read endpoints for rule state. The placeholder `{am_name}` is `grafana` for the built-in Alertmanager, or the datasource UID of an external one.